Section 10.13 Additional Considerations, in preliminary protocols drafted by Anthropic's clinical-trial-protocol skill, holds study-specific operational details not covered elsewhere, such as biospecimen handling, imaging core lab procedures or centralized assessments. It specifies any special equipment or facility requirements. If applicable, it also gives emergency procedures: 24/7 contact information for the study team, emergency unblinding procedures, and management of medical emergencies related to the intervention.